**Q: I saw prompt caching minimums listed for Claude Opus 4.1 and Opus 4.5, so I figure both are still current on the Claude API?**

Having a listed caching minimum (1,024 tokens for Claude Opus 4.1, 4,096 tokens for Claude Opus 4.5) doesn't make a model current. On the Claude API and the other Anthropic-operated platforms, Claude Opus 4.5 is deprecated and Claude Opus 4.1 is retired.

The status can differ elsewhere. Claude Models on Google Cloud (Google managed) and Amazon Bedrock each decide their own retirement schedules, so if you reach Claude through either of those, check that platform's schedule instead of assuming Anthropic's status for the model carries over.